Deciding where a Claude Enterprise file lands on disk is the client's job in a Compliance API export. With curl, supply the name yourself, for example `--output "dashboard_mockup_v1.pdf"`, because `--remote-header-name` (`-J`) does not understand the header form the API sends for every file. Scripts should strip a supplied name to its base name, permit only filesystem-safe characters, and reject anything starting with `.` or `-`. The name comes from the file's `filename` field or from decoding the percent-encoded `filename*` value of `Content-Disposition`, which is RFC 5987 extended form.